`make reset` is the first step of a new test run in riv2025-long-horizon-coding-agent-demo, Anthropic's archived demo of an agent that builds apps from GitHub issues. It resets all state by deleting the `agent-runtime` branch, where the agent's generated app is committed, clearing SSM and emptying S3.

```bash
make reset
```